**Questions and answers: the reach of Claude's Microsoft 365 connector**

**Will Claude open my old Office files?**
Yes. From SharePoint and OneDrive, Claude reads Word, Excel, and PowerPoint files, and the older .doc, .xls, and .ppt formats are included. It also opens PDFs.

**What about data exports and logs?**
These plain-text types are readable: .txt, .md, .csv, .tsv, .json, .xml, .html, .htm, and .log. Formats beyond Office files, PDF, and these text types can't be read.

**I archived an email. Can Claude still find it?**
It can if the message sits in the Archive folder of your primary Outlook mailbox, since Claude searches every folder there. The Online Archive, also known as the In-Place Archive, is a separate mailbox that Claude doesn't search, so mail moved there by a retention policy stays out of results. Either move the message back to a primary mailbox folder, or open it in Outlook and paste its content into your chat.

**A Word file opens for me in Microsoft 365. Why is it missing from Claude's results?**
One possible cause applies to work or school accounts on Enterprise plans: your organization may block the document's Microsoft Purview sensitivity label in Claude. A blocked label can leave the document out of search results, even when its format is supported.

**Can Claude use my work account and my personal account together?**
No, only one Microsoft account can be connected at a time. On Free, Pro, Max, and Ultra plans, you change from a work or school account to a personal account, or the reverse, by disconnecting and then connecting again.